A tool-calling loop has to decide after each Claude response whether to finish, execute tools or give up. In the Claude Cookbook recipe "Tool search with embeddings" (November 24, 2025), written in Python with the Anthropic SDK, only two outcomes count as expected: a final answer, which ends the run, and a tool request, which triggers execution. Anything else prints an "Unexpected stop reason" message and leaves the loop. The decision rests on `response.stop_reason`, whose two handled values are `end_turn` and `tool_use`.

```python
else:  # neither "end_turn" nor "tool_use"
    print(f"\nUnexpected stop reason: {response.stop_reason}")
    break
```